**I'm new to this. I dropped managed-settings.json onto my test laptop. How can I tell that Claude Code actually picked it up before I push it to everyone?**

Open Claude Code in a terminal on that one machine and run `/status`. When the managed settings file applies, the output lists it as a setting source:

```text
Setting sources: Enterprise managed settings (file)
```

Once you see that line, roll the file out to the rest of the fleet. If the file isn't listed, hold off and troubleshoot. Keep in mind that when more than one mechanism delivers a policy to the same machine, Claude Code by default uses one and ignores the others.